**Q: We've got a big COBOL backlog on an old benefits system. If we used Claude Code on it, our engineers would still approve what gets merged, right?**

Yes, that is how Anthropic describes the use case. In its account of modernizing legacy government technology, the agency's engineers set the architecture and sign off on every merge. Claude Code does four things within that arrangement: it reads the legacy systems, documents logic that was never recorded, writes tests, and moves modules to modern languages. Anthropic pitches this as a way to update a COBOL backlog years ahead of plan, and says it is best for agencies running decades-old benefit, tax, and case systems.